The `scripts/ops` prefix goes in front of each `make` target when Anthropic's openshell-policy quickstart uses its containerized NVIDIA OpenShell gateway. It sends the command into the ops container that runs beside the gateway.

```sh
scripts/ops make test
```

Five targets are exceptions and run on the machine itself, with no prefix: `make dev`, `make apply`, `make image`, `make pki` and `make gateway-up`.